The `/privacy-legal:use-case-triage` skill belongs to the privacy-legal plugin in Anthropic's claude-for-legal GitHub repository. It decides whether a data processing activity needs a privacy assessment. Step 4 of its workflow is the privacy policy conflict check, in which Claude is told to open the plugin's practice configuration file and read the heading that records the company's policy promises:

```
~/.claude/plugins/config/claude-for-legal/privacy-legal/CLAUDE.md
## Privacy policy commitments
```

The instruction is to compare the proposed activity with every commitment stated under that heading.